Porting a comic-book cataloging service from Python to Go, a developer finds hand-written code that trades a Microsoft Entra token for Claude API access and renews it on a schedule. She would rather not translate it.

She can drop it. With Workload Identity Federation on Azure Kubernetes Service, the Anthropic SDK performs the `POST /v1/oauth/token` exchange and the refresh loop once it is given a source for the Entra token. The option's name depends on the language:

- Python: `identity_token_provider`
- Go: `option.WithFederationTokenProvider()`
- TypeScript: `identityTokenProvider`
- Java: `IdentityTokenConfig`
- C#: `IdentityTokenProvider`
- PHP: `identityProvider`
- Rust: `.identity_token()`

Where the option takes a token provider, the SDK calls that provider again for each refresh. Her service still has to obtain the Entra token; the SDK covers the Anthropic exchange that follows.